**What Agent Proxy blocks**

Agent Proxy, the network layer between a Claude Tag sandbox and external hosts, decides which outbound requests from Claude's Slack channel sessions may proceed in an Anthropic-hosted environment. It checks three allow layers: a credential's allowed websites, an allowed domain, and the network access level of the environment. A request that none of the three allows is blocked. GitHub API requests and git operations are outside this check because they travel through the separate GitHub proxy.